The social-content-engine skill's worked example, in Anthropic's small-business plugin, shows how the first Canva rate-limit error of a session is handled. At row 4 of the sample run for Okonkwo Mechanical, Canva returns the error, so Claude waits 60 seconds and retries only the affected candidate design, which succeeds. The owner is not told. The example's reasoning is that a transient spike "costs a minute and no decision."